**Q: We did a cleanup and archived a bunch of things, and now a Managed Agents deployment is failing. How do I see which archived item broke it?**

List the runs with `GET /v1/deployment_runs` (Claude API, Managed Agents beta) and look at a failed run's `error` object. It carries a `type` and a human-readable `message`. Six types point to an archived or disabled dependency:

- `environment_archived_error`: the deployment's environment was archived
- `agent_archived_error`: the deployment's agent was archived
- `vault_archived_error`: a vault the deployment references is archived
- `memory_store_archived_error`: a memory store the deployment references is archived
- `workspace_archived_error`: the deployment's workspace was archived
- `organization_disabled_error`: the deployment's organization is disabled

Adding `has_error=true` to the request limits the list to failed runs.